**I thought "AI Capabilities and Limitations" was the prompting course for Claude Cowork users. Do I have the wrong one?**

You do. "AI Capabilities and Limitations" is a deeper survey of what generative AI tools can do across modalities and surfaces. The Claude Academy course "Introduction to Claude Cowork" recommends it as a learning path for going further, and its subject is generative AI tools in general.

The path that covers prompting is "AI Fluency: Framework & Foundations," which the same Cowork course also recommends. That one deals with prompting, evaluating output, and knowing when AI is and isn't the right tool. Choose "AI Capabilities and Limitations" when your question is about what these tools are able to do.